**I leave Claude Code running unattended with retries on. If it hits a usage limit that won't reset for ages, can I make it give up rather than sit there waiting?**

You can, from Claude Code 2.1.301 on. Unattended retry mode is the mode tied to the `CLAUDE_CODE_RETRY_WATCHDOG` variable, and 2.1.301 added a companion variable for your situation:

```bash
CLAUDE_CODE_RETRY_WATCHDOG_MAX_USAGE_LIMIT_WAIT_MS
```

It lets unattended retry mode end a request when that request reaches a usage limit that resets too far away. The request stops at the limit instead of waiting for the reset to arrive.